**Questions developers ask about the turn after a refused Claude request**

*What does refusals and fallback cover on Claude Platform?*
It covers the case where the Claude model you requested declines a request, and the ways to obtain an answer from a different model. That second model is the fallback model. For Claude Fable 5.2, for instance, the permitted fallback models are `claude-fable-5-1`, `claude-opus-5` and `claude-opus-4-8`.

*Once the fallback model has replied, which model should get the user's next message?*
The one that replied. If Claude Fable 5.2 declined and Claude Opus 5 answered, the follow-up belongs with Claude Opus 5.

*Do server-side and client-side fallback both handle that?*
Yes, each by its own means. Server-side fallback holds later turns on the answering model through sticky routing. Client-side fallback reaches the same result through its fallback state.

*Does the fallback model see what the declining model was thinking?*
No. None of the permitted fallback models can read the thinking of the model that declined, so the answer is produced without that reasoning. The API drops the unreadable blocks, returns no error and doesn't bill them.

*And if the conversation later returns to the model I asked for first?*
The originally requested model then reads the thinking of both models. In the example above, Claude Fable 5.2 would read its own thinking and Claude Opus 5's. One exception applies: some model pairs work only on the cloud platforms listed under Preserved thinking, so check your pair and your platform there before counting on it.

*Is every model covered?*
Claude Haiku 5.5 has no permitted fallback models, no server-side fallback and no fallback credit. With `fallbacks: "default"`, a request that it declines stays declined, and a `fallbacks` list returns a 400 error.